**Does my model require unchanged history?**

Developers deciding whether their Claude API client may rewrite old turns should first look at the model in use. If it is Claude Haiku 5.5, Sonnet 5.5 or later, Opus 5.5 or later, Claude Mythos 5.1 or 5.2, or Claude Fable 5.1 or 5.2, the conversation should only ever grow by appending. These are today's models with preserved thinking, the feature under which a `thinking` block stays valid only while the system prompt, tools and messages before it are resent as they were.